Limiting which models may be used, restricting activity by project, or applying working-hours controls can all happen before Claude runs, if a Claude Enterprise organization's AI security server acts as a policy engine and denies requests that break its rules. The same server can hand each transcript to a data loss prevention (DLP) scanner and block prompts holding classified or regulated material. Both patterns are built on Inference hooks, and the DLP pattern is the most common deployment.